**Q: I've reviewed plenty of initiation notes where the forecast rationale is two paragraphs. How much depth does the initiating-coverage skill demand for assumptions, scenarios and management?**

Task 5 (Report Assembly) of that skill, in the equity-research plugin of Anthropic's anthropics/financial-services repository, gives word counts for each. Projection Assumptions must run 2,000-3,000 words with product-by-product and region-by-region detail. Scenario Analysis must run 1,500-2,000 words and give specific parameters for the Bull, Base and Bear cases. Management bios run 300-400 words each for 3-4 key executives. Thin assumptions and vague scenarios both appear on the Task 5 list of common pitfalls.